To enter a Zoom Video SDK session, a Flutter app joins with a signed token. The partner-built Zoom plugin, found in the knowledge-work-plugins repository that Anthropic publishes on GitHub, places this third in its recommended workflow, once the SDK has been initialized and event listeners are registered. The app performs the join by passing its join configuration, `joinConfig`, to `joinSession`:

```text
joinSession(joinConfig)
```